Telling an auto mode classifier decision from a permission rule in telemetry was the goal of an OpenTelemetry change in Claude Code 2.1.301, which added the fields `classifier_verdict` and `permission_mode`. Learning which built-in rule a classifier block matched takes another field, `classifier_category`, present when `OTEL_LOG_TOOL_DETAILS=1`. All three fields are carried on the event called `tool_decision`.